**One client per model, and two organizations behind them**

Some applications configure a separate client for each Claude model. If the client for the fallback model authenticates as another organization, it can't redeem the credit token from the first model's refusal. Fallback credit, a Claude Platform beta enabled by `fallback-credit-2026-07-01`, expects the retry to use the same credentials as the refused request. The mismatch produces a 400 `invalid_request_error`, `fallback_credit_token: does not belong to this organization`, whose last words become `this account` on Amazon Bedrock and on Claude Models on Google Cloud (Google managed).